The operations dashboard for a coin-collecting assistant counts how often a server-held chat can't be resumed, and the developer wants to split that count by cause. Every failure looks the same in the logs.

It will stay that way. The assistant uses message threads, a beta Messages API feature (header `message-threads-2026-08-12`). When the API can't serve a continue request, it returns a 404 carrying this value and gives no reason:

```
error.details.error_code: "thread_not_found"
```

Several causes share that code. The thread may have expired, which happens 5 minutes after its last request. The API may not have stored the previous turn. The new messages may add something the stored conversation can't take, such as a collector's first coin photo in a chat that had no images. A request from a different organization, workspace, user or service account is another cause. The recovery is to replay the full conversation in a new create request.